A developer using a Model Context Protocol SDK should expect an extension to be off until it is explicitly turned on, even when the SDK includes support for it. Some SDKs may not implement a given extension at all, and the place to check is the SDK's documentation, which SHOULD name the supported ones. Disabled-by-default with explicit opt-in is a MUST in the SDK Implementation rules of SEP-2133, the MCP proposal created 2025-01-21 and now Final.